An indie game studio runs an agent that tidies level scripts. The job needs nothing from the internet, and the developer has been writing "do not browse" into the prompt. Claude Managed Agents handles this in configuration. The built-in toolset, a `tools` entry of type `agent_toolset_20260401`, has two places for settings. `default_config` holds the permission policy for the toolset, and `configs` lists individual tools by name so that each can be switched off. The Python call below sets the `auto` policy, under which a call can pause for approval, and disables both `web_fetch` and `web_search`.

```python
agent = client.beta.agents.create(
    name="Level Script Cleaner",
    model="claude-opus-5-6",
    tools=[{
        "type": "agent_toolset_20260401",
        "default_config": {"permission_policy": {"type": "auto"}},
        "configs": [
            {"name": "web_fetch", "enabled": False},
            {"name": "web_search", "enabled": False},
        ],
    }],
)
```